Taking over a parking-garage support agent from a colleague who saved no job IDs, a developer needs the history of its memory reorganizations, including those filed away long ago.

Those jobs are Claude Managed Agents dreams (research preview on the Claude API), and the list call returns the workspace's dreams newest first. The basic Python SDK form is `client.beta.dreams.list(limit=20)`, which omits archived dreams. Setting `include_archived` to `true` brings them in:

```python
for listed_dream in client.beta.dreams.list(limit=100, include_archived=True):
    print(listed_dream.id, listed_dream.status)
```

`limit` defaults to 20 and can be at most 100, and the `page` cursor paginates through longer histories. In C# and Go, the names are `Limit`, `Page` and `IncludeArchived`. Dream endpoints require the `dreaming-2026-04-21` beta header, which the SDK sets on the call.